The `<frontend_aesthetics>` prompt, which Anthropic published on November 12, 2025 to steer Claude's frontend design, includes an item on motion. It covers what animation is for, which tools to prefer for HTML and for React, and where to spend the effort:

```
- Motion: Use animations for effects and micro-interactions. Prioritize CSS-only solutions for HTML. Use Motion library for React when available. Focus on high-impact moments: one well-orchestrated page load with staggered reveals (animation-delay) creates more delight than scattered micro-interactions.
```